Two teams at a car wash franchise share one design note. The point-of-sale team writes C#, the website team writes PHP, and both must make Claude Opus 5 record a loyalty visit through a function on every request. The note was written from a Python sample, and neither team can find the setting under the name it gives.

The Claude API parameter that forces tool use is `tool_choice`, and its spelling follows the SDK language. C# and Go use `ToolChoice`, with a capital first letter. PHP and Java use `toolChoice`. Python keeps `tool_choice`.

In each language the type is set to `tool` for a tool the developer names or `any` for one Claude picks. Claude Opus 5 accepts both, except with manual extended thinking. Fable and Mythos 5.2 and 5.1, and Opus and Sonnet 5.6 and 5.5, return a 400 error.